**Q: After installing the MCP tunnel chart, what hostname does Claude use for each of my servers? I don't see a hostname setting anywhere.**

The hostname comes from the route key. In the Anthropic Helm chart for MCP tunnels (research preview on Claude Platform), every key under `gateway.config.routes` becomes a subdomain of your tunnel domain, and its value is the address of the upstream MCP server as reached from the cluster.

```yaml
gateway:
  config:
    routes:
      docs: http://docs-mcp.internal:8080
      search: http://search-mcp.internal:8080
```

Given this configuration, Claude reaches the first server at `docs.<your-tunnel-domain>` and the second at `search.<your-tunnel-domain>`. Pick each key with the subdomain you want in mind, and add one entry per upstream MCP server.